To stop runaway costs, the developer of a patent-search assistant wrote a timer that kills any agent run after twenty minutes. Cheap long runs get cut off, expensive short ones slip through, and a killed run has to be started again from the beginning.

Claude Managed Agents (beta) can limit money directly. Passing `budget` when a session is created puts a hard dollar cap on that session's spend. The amount is written in cents: "500" means $5, so a $20 ceiling is "2000", while "20" would allow only twenty cents.

Hitting the cap does not end the session. It pauses with `budget_reached`, and it resumes once the budget is changed or removed. The patent tool can watch for that pause, ask the user whether the search deserves more spend, and change the budget if the answer is yes.